**The `--side` flag of the commercial-legal cold-start interview**

The `--side` flag belongs to the cold-start-interview skill in the commercial-legal plugin, part of Anthropic's claude-for-legal repository. It takes `sales` or `purchasing` and limits the interview to Part 2, the playbook, calibrated to that side. Answers go to `### Sales-side playbook` or `### Purchasing-side playbook` in the practice profile, the plugin's config file. Part 0 (practice setting, role, integrations), Part 1 (team, volume, mix) and Part 3 (escalation matrix) are not asked again, since they are side-agnostic.

```
/commercial-legal:cold-start-interview --side sales
/commercial-legal:cold-start-interview --side purchasing
```